# How to Verify a Domain for Claude SSO

Verifying a domain comes before configuring single sign-on (SSO) for a Claude Team plan, Enterprise plan, or Claude Console organization. The proof of ownership is a DNS TXT record.

1. Open the settings page. In Claude, this is **Organization and access** at claude.ai/admin-settings/organization. In Console, it is **Identity and access** at platform.claude.com/settings/identity. The Console page appears only if you have worked with Sales to enable SSO or completed a merge proposal.
2. Find the **Domains** section and click "Add or edit domains."
3. In the **Update organization email domains** modal, enter each domain and click the "+" button. Click "Save" when the list is complete.
4. Back in **Domains**, click "Verify" to the right of the domain.
5. Type the domain into the text box and click "Continue."
6. Copy the TXT record's Value with the copy button. It starts with `anthropic-domain-verification-` and runs longer than the box shows. Save it before leaving the screen, since it is not displayed again once the domain is Pending.
7. At your DNS provider, add a TXT record with that string as its Value. Paste it exactly, because it is case-sensitive. Keep your existing TXT records and add this one beside them. The domain must match what you typed in step 5, subdomains included.
8. Wait 10 minutes for the change to propagate. Global propagation can take 24-48 hours.
9. Look for the green "Verified" badge, after which you can close the instructions page. If the status reads "Pending," click "Refresh" to re-check DNS. The status changes only when the published record exactly matches the expected value.